**Where an MCP request states its version**

Writing a server for a weather-station network, Yusuf stores the version from a client's first message in memory and assumes that it holds for everything that follows. Later messages are never checked.

That design does not match Model Context Protocol (MCP) version `2026-07-28`. In this version every request declares the protocol version it is using, through the `io.modelcontextprotocol/protocolVersion` key in its `_meta` field:

```json
"_meta": {
  "io.modelcontextprotocol/protocolVersion": "2026-07-28"
}
```

The server accepts or rejects each request independently. Yusuf should drop the remembered value and read the key on every incoming request. When the declared version is one his server does not support, it responds with an `UnsupportedProtocolVersionError` listing the versions it does support. On the Streamable HTTP transport, the same value also arrives in the `MCP-Protocol-Version` header.